**My assumption is that a hole in one of the third-party services that Claude for Financial Advisors connects to gets reported to Anthropic under the plugin's security policy. Correct?**

That isn't correct. The policy in anthropics/claude-for-financial-advisors covers only the contents of that repository, which it spells out as the skill, agent, and connector definitions. A connector is how the plugin draws data from a third-party system, and while the connector's definition in the repository is in scope, the third-party service itself is not. A vulnerability in such a service should be reported to that service's maintainers. Claude itself is treated the same way: flaws in Claude fall outside this repository's policy and should go to Claude's maintainers.